**Q: Thinking block comes from a different org and a different model. Do I get two reasons back?**

You get one. When a block would fail several binding checks in the beta Messages API, its `thinking_dropped` entry in `input_transformations` reports a single `reason`, chosen in this order of precedence:

1. `organization_binding_mismatch`
2. `end_user_binding_mismatch`
3. `model_binding_mismatch`
4. `prefix_binding_mismatch`

Your removed block would therefore be reported as `organization_binding_mismatch`, and the model mismatch would not appear. A reported reason doesn't rule out failures lower on the list, so a block marked `model_binding_mismatch` may also fail the prefix check. Reporting requires the header `anthropic-beta: thinking-binding-controls-2026-08-01`.